**"Nothing is kept" in the old notes: does it still hold?**

The architecture notes for a furniture retailer's product-description generator say that Anthropic keeps no prompts or outputs. That line was written for Amazon Bedrock, and the service is now moving to Claude Platform on AWS.

The line doesn't carry over by default. Zero Data Retention (ZDR) is opt-in on Claude Platform on AWS. It follows the first-party Claude API policy and is available on request through the Anthropic account representative.

Any production workload that depends on data-retention guarantees needs two confirmations before it migrates:

1. ZDR is enabled for the organization.
2. ZDR applies to the models in use.

The second check is separate because an arrangement might not cover every model. Covered Models, including Claude Opus 5.6, require 30-day data retention unless the organization qualifies to use them under ZDR. The account representative can say whether it qualifies.